A two-person tool and die shop has nothing linked to Claude. The toolmaker has a customer's email and a PDF drawing, and he assumes he must get his mail system connected before Claude can read the request.

He does not have to. The `customer-inquiry-intake` skill in the Claude for Manufacturing plugin, which pulls specifications, quantities and dates out of a request for quote (RFQ), runs on a pasted email and an uploaded PDF with no connector at all. A connector is a link to one of the plant's systems, and the skill can read Microsoft 365 mail, attachments and document libraries through one. When Microsoft 365 is not available, the skill accepts the RFQ pasted or uploaded, and extraction is unchanged.

The toolmaker pastes the email into the chat, uploads the PDF and asks, "can we quote this?"